`firstCall` and `secondCall` (`first_call` and `second_call` in Python) are the upload handlers in Anthropic's file transfer samples for Claude connectors, which use the experimental `io.modelcontextprotocol/files` extension. Inside them, throw the protocol errors that you mean to send, such as `-32602`. Any other exception becomes a `complete` result with `isError: true` and a generic message. Log the error's type, not its text, which can hold a URL. The Python version:

```python
except MCPError:
    raise
except Exception:
    return {
        "resultType": "complete",
        "isError": True,
        "content": [{"type": "text", "text": "The tool failed. It might have done part of its work."}],
    }
```